Developers deciding where to run an agent whose tools execute in their own sandbox can pick the Claude API, Claude Platform on AWS, or Claude Models on Google Cloud (Anthropic managed). All three offer the capability in beta. Choosing Google Cloud adds engineering work, since the worker has to be code that you write, and it does its job by calling the Environments Work endpoints. The capability is the self-hosted sandbox feature of Claude Managed Agents.